**One voice across parallel segments without TTS**

Keeping the same voice through every clip needs no TTS, voice clone or lipsync overlay in the quickdesign plugin's UGC video pipeline, which says the match happens natively inside Seedance 2.0. The clips after the first run in parallel, one Seedance API call apiece. Their picture reference depends on the style: an edited image for angle-cut, the unchanged original for single-reference. What they must all share is Segment 1's audio file, passed through `--reference-audio`:

```bash
quickdesign video generate \
  --provider seedance \
  --reference-image <segN-ref.png> \
  --reference-audio <seg1-audio.mp3> \
  --aspect-ratio 9:16 --duration <Ns> --resolution 1080p \
  --wait -o <segN.mp4> \
  -p '<@Image1 + action + dialogue + no-music + no-subs + 9:16>'
```